**What the Atlar connector for Claude does**

The Atlar connector is an entry in the Claude marketplace that links Claude to Atlar, a treasury platform for finance teams. With it, Claude can query the user's live Atlar data. The listing gives seven examples of that data: bank accounts, balances, cash flows, transactions, payments, forecasts and treasury policies. Its tagline reads: "Query your live treasury data: accounts, balances, transactions, and forecasts—directly from Claude."